A real-estate listing writer ran on an earlier Opus model with reasoning switched off. After the developer points it at Claude Opus 5.6, every request fails with a 400 error.

The cause is this field in the request: `thinking: {"type": "disabled"}`. Adaptive thinking is always on for Claude Opus 5.6, and that value is rejected with a 400 at every effort level. The fix is to drop the `thinking` field entirely (`Thinking` in C# and Go).

The migration also calls for retesting effort, the `output_config.effort` setting in the Messages API that controls token spending. The same level yields a different amount of thinking on Claude Opus 5.6 than on Claude Opus 5.5. The default has shifted too: Claude Opus 5.6 defaults to `medium`, one step below the `high` default of Claude Opus 5 and earlier Opus models.